A new Claude Code session on Fable 5.2 can start with fast mode off even though the person's settings contain `"fastMode": true`. Fast mode is the faster, more expensive per token way of working, and on this model a saved setting counts only for someone who has run `/fast` while Fable 5.2 was the model in use. To meet that condition, switch to Fable 5.2 and turn fast mode on there with `/fast`.